Suppose a problem calls for n objects in ℝ^k such that any k of them are independent, or for some comparable genericity property. Choosing n distinct values of t and taking the points `(1, t, t², ..., t^{k-1})` meets the requirement for free. Any k of these vectors form a Vandermonde determinant, which is nonzero, so they are linearly independent. The curve is called the moment curve, and the math-olympiad skill in the GitHub repository anthropics/claude-plugins-official files the technique as "Moment curve for distinctness".